**I'm fairly new to this and not sure which add-ons to switch on for Claude Enterprise, and I'd rather not trip over the usual setup problems. Would Anthropic's admin webinar help with either?**

Both are on the agenda of "Configuring Claude: Guidance for Enterprise Admins." One topic is extending Claude's abilities: which connectors, skills and plugins to enable first, and what to configure in the Claude app, Cowork and Claude Code. Another is avoiding common mistakes, where the webinar goes over the setup issues that admins hit most often and how to prevent them. The Anthropic Customer Success team runs it as a hands-on walkthrough made up mostly of demos.